**Q: A derived insight read in Minutes Conversation Memory failed with an explicit error, yet relationship questions across meetings get answered. Is that failure expected?**

A: Yes, if it was a compatibility-only read. The Claude marketplace listing for Minutes Conversation Memory says that compatibility-only derived insight and annotation reads still fail explicitly until their source provenance, meaning where the underlying material came from, can be revalidated. The failure is stated behavior while that condition is unmet.

Cross-meeting relationship answers are handled another way. Minutes rebuilds them from bounded live policy-authorized snapshots, so each such answer is drawn from a limited, current view of material that policy authorizes.